**Q: Once I've claimed a Claude username it's mine permanently, isn't it? And if it ever did change, old links would redirect?**

Neither is true. Having a username doesn't give you ownership of it. Anthropic may change, remove, or reassign it, change or remove parts of your Claude profile, or turn the profile off, including if you don't follow the rules.

If Anthropic changes your username, links to the old one stop working and don't forward, so share your new profile link instead. If it removes your username, your profile becomes private and its name, bio, links, and collections are removed. Any photo you added stays on your account. Usernames and profiles are in beta on Ultra plans.